Holding a project's specification, its tests and its code to one another is the aim of a Claude marketplace plugin for spec-anchored development. The plugin pursues that aim with skills, with guidelines that say how the specification is kept and implemented, and with tools. That plugin is SpecSheriff, and its guidelines and tools carry its name: the SpecSheriff guidelines and the SpecSheriff tools.